**How do I test file transfers with my custom connector in Claude?**

You can't test them that way. A custom connector is an MCP server added to Claude by its URL, and Claude doesn't transfer files for one. File transfers are among the exceptions to the general rule that custom connectors and directory connectors share a runtime; MCP Apps and skill scanning are the others. To exercise file transfers, use a connector added from your listing in the Connectors directory. The custom connector is still the place to check the connection, your tool list, and ordinary tool calls.